The desktop extension allowlist in Claude limits members to installing the Claude Desktop extensions on the organization's list. An Owner turns it on, and on Enterprise plans a member whose custom role has **Owner access** can do so too. Editing the list is a separate permission on Enterprise plans: a member whose custom role sets **Libraries** to **Can manage** can change which extensions are on the list but can't change the toggle that enables it.